**Q: We only put non-competes in some of our offers. Does the claude-for-legal hiring-review skill take our own policy into account before it gets into state law?**

It does, and in that order. The hiring-review skill in Anthropic's employment-legal plugin tells Claude to apply the house restrictive covenant policy first. That policy is read from `~/.claude/plugins/config/claude-for-legal/employment-legal/CLAUDE.md`, and the opening question is, in the skill's words, "does this hire even get one?" The skill recognizes that some companies use covenants selectively, as yours does.

Only after the house policy has been applied does Claude research the overlays from the jurisdiction, meaning the rules on enforceability where the employee will work.